**`types/index.d.ts` in a Claude Code mod**

`types/index.d.ts` declares a Claude Code mod's `PluginState` values and any namespace the mod adds to the mods API. It's required when the mod uses `$.state` or adds such a namespace. The `types` field in the plugin manifest, `.claude-plugin/plugin.json`, can name another path for the file. Leaving `types` out of the manifest requires Claude Code v2.1.299 or later.